**Q: Why does my key listing stop at 20? We definitely have more than that.**

Twenty is the default page size. The Claude API's List API Keys endpoint, `GET /v1/organizations/api_keys`, takes an optional `limit` query parameter for the number of items returned per page. When you omit it, the value is 20. The allowed range runs from a minimum of 1 to a maximum of 1000.

```bash
curl "https://api.anthropic.com/v1/organizations/api_keys?limit=1000" \
    -H 'anthropic-version: 2026-10-21' \
    -H "Authorization: Bearer $ANTHROPIC_API_KEY"
```

`limit` sizes a single page and does not cap the total. If `has_more` is true in the response, fetch the next page by passing the response's `last_id` as `after_id`.